Suppose a Claude Platform request combines a tool that Anthropic runs, a tool that your application runs from Anthropic's schema, and a tool that you wrote from scratch. All three go into one list, the `tools` array. The first is called a server tool, since it executes on Anthropic's infrastructure. The second is a client tool: Anthropic supplies the definition and your code performs the work. The third is a user-defined tool.